**What stops and what keeps going when async work fails**

In a Claude Managed Agents (beta) session with async tools, the agent makes tool calls from short scripts that it writes, and a client answers those calls. The agent, its scripts and the client's code don't necessarily stop together. A client has four failure cases to handle: a tool result that fails to send, an event stream that ends early, a model refusal or error, and a call that the server closes. The last two are cases where one party halts and another continues.

**The agent stops, the scripts don't.** A model refusal or an error can stop the agent while its scripts stay open. Those scripts can keep the session's status at `running`. A dashboard that shows only that status can therefore present a stopped agent as a busy one.

**The call closes, the client's code doesn't.** The server can close a call while the client is running it, and an interrupt is one occasion for that. Suppose that a user interrupts the session partway through a long index rebuild run by a custom tool. The server closes the call, but the rebuild continues in the client's code. A self-hosted worker can likewise still run a closed call. If the client later sends a result, the server ignores it. The sign to watch for is the error result that the server produces for the call.

| Case | Stopped | Possibly still active |
| --- | --- | --- |
| Refusal or error | The agent | Its open scripts |
| Closed call | The call on the server | The client's code, a self-hosted worker |

The other two cases concern the connection: a failed send and a stream that ends early.